Drivers text a car wash to book one of three packages. The kiosk software keeps a lookup table of spellings ("Deluxe", "deluxe wash", "DLX") to clean up whatever claude-sonnet-5-6 returns.

That table is unnecessary with structured outputs, the Claude API feature that applies a JSON schema to the response. When a field has `enum` or `const`, the output of claude-sonnet-5-6 matches the listed values exactly:

```json
{
  "package": { "type": "string", "enum": ["basic", "deluxe", "ceramic"] },
  "site": { "const": 7 }
}
```

Values can only be strings, numbers, booleans or nulls. Listing whole package objects, each with a name and a price, inside the `enum` would earn a 400 error, since complex types in enums are unsupported. The kiosk can look up the price from the package name. Some rules and limits differ on Claude 5.5 and earlier models.